Claude is answering questions in a brewery's distribution channel on Slack, but the weekly usage report, written in Java, lists that channel as off. The report found `null` for the `enabled` setting and treated it as false.

That `null` doesn't mean off. Get Slack Channel in the Claude Tag API (beta, Claude Enterprise organizations only) takes the channel's `slch_` ID, obtained from a lookup by Slack's IDs. Without `include_inherited`, it returns stored values only, so a setting that the channel inherits appears as `null` in the JSON.

The parameter is spelled `includeInherited` in the Java and PHP SDKs and `IncludeInherited` in C# and Go. Stored values are useful for seeing what is kept on the channel itself. To learn whether Claude is on, the report has to read what applies in the channel and stop inferring the answer from stored values.